Akil — New York City gives Claude users read-only access to public records, so records can be looked up through it but not changed. Its marketplace listing sets two further limits. Coverage is focused on New York City, and Akil does not make official agency determinations.